**Where the embedded CLI is extracted**

A temp directory called `claude-agent-sdk-<uid>` (on Windows, `claude-agent-sdk`) is where the Claude Agent SDK for TypeScript has put the extracted embedded CLI since version 0.3.309. Earlier versions used Claude Code's temp root. A previously extracted file is replaced if its bytes differ from the embedded binary and reused if they match. The function that writes to this per-user directory is `extractFromBunfs()`.